**Question:** I always assumed Claude was text-only. I have a picture of a sales chart I can't make sense of. Am I out of luck?

**Answer:** You're not. Anthropic's Claude can analyze images: it interprets what an image contains and helps you with it. Analyzing chart data is one of the tasks it assists with, so your sales chart fits. Claude can also describe what's depicted in an image, which is useful when you want an explanation of a picture in words. Ask Claude about the chart and tell it what you're trying to understand from the data.